**The session resume screen in Claude Code 2.0.27**

The session resume screen in Claude Code gained two navigation aids in version 2.0.27, released on October 24, 2025: filtering by the current branch, and search. Both were added to make the screen easier to navigate. Permission prompts changed in that release too, receiving a new UI.